To confirm that a newly scaffolded Claude Agent SDK application is properly configured and ready for use, the Agent SDK Development Plugin (`agent-sdk-dev`, in anthropics/claude-plugins-official) relies on two language-specific verifier agents. Python projects go to `agent-sdk-verifier-py`, while TypeScript projects go to `agent-sdk-verifier-ts`. This step comes only once the project files exist and the dependencies have been installed. The instruction for Claude to launch the matching verifier at that point is part of the plugin's `/new-sdk-app` command.